One internal gateway at a game publisher forwards localization requests to the Claude API for three studios, each with its own workspace in the Claude Console. The gateway's maintainer has been juggling three secrets and a lookup table, and would prefer a single credential.

The **Scope** setting of a Developer API key, the secret that lets code call Claude, sets the workspace that the key works in. For a key that needs several workspaces, the maintainer chooses **Organization** as the scope in the **Create key** dialog.

That choice brings a requirement. Each Claude API request made with the key must name a workspace in the `anthropic-workspace-id` header. The gateway therefore works out which studio a request belongs to and puts that studio's workspace in `anthropic-workspace-id` on every call.